Creating a session fails immediately for a wind-farm maintenance planner, though a nearly identical request worked last week. The only change: the agent moved from a cloud environment to one the company hosts itself, and the request still attaches the store of turbine notes that the agent draws on.

The planner runs Managed Agents on Claude Platform on AWS, the Anthropic-operated access to Claude through AWS infrastructure. On that platform, sessions on self-hosted environments cannot attach memory stores, and the attempt is rejected at session create. Sessions on cloud environments attach memory stores as usual, which explains last week's success.

The developer has two options within this rule. She can run the sessions that need the memory store on a cloud environment, or keep the self-hosted environment and create those sessions without a memory store attached.